**Cleanest way in Python to print reasoning, tool names and text from one Claude response?**

Loop over `response.content` and match on each block's type:

```python
for block in response.content:
    match block.type:
        case "thinking" if block.thinking:
            print(f"Thinking: {block.thinking}")
        case "tool_use":
            print(f"Tool call: {block.name}")
        case "text":
            print(block.text)
```

The guard `if block.thinking` means only thinking blocks that contain text get printed. The `tool_use` case shows the tool's name, and the `text` case shows Claude's reply.

Here `response` comes from `client.messages.create` in the Anthropic Python SDK, called with `thinking={"type": "adaptive", "display": "summarized"}`. Run the loop on each response of your tool loop, because interleaved thinking lets a model like Claude Opus 5.6 reason between tool calls, and a response may start with thinking about the result you just returned.